**Splitting traffic into two workspaces, but both show standard retention. What did we miss?**

*We want one Claude API workspace for ZDR-eligible end customers and one for the rest. I believed the Platform Zero Data Retention terms would supply the ZDR side.*

You may be missing Legacy ZDR, which you need if you separate traffic by workspace. Without it, workspaces have standard data retention, and accepting the terms alone doesn't change that.

To find out whether you have it, look at a new workspace's setting on the Data retention page of the Claude Console, at platform.claude.com/data-controls/retention. If your organization lacks Legacy ZDR, ask your Anthropic account team about getting it, and do so before you separate eligible traffic from other traffic.